A wedding-venue booking platform tags each request to Claude with the venue's user profile ID, and its product manager asks whether the storage step can wait until after launch. The answer depends on whether the company wants Safety Cases for that traffic.

When a company offers Enterprise Frontier Safeguards (EFS) to its customers on Claude Platform, step 3 of setup connects a bucket, and that bucket should be one that can receive Transcripts and Safety Cases. A Transcript is a copy of prompts and responses in readable form. With no bucket of that kind, requests carrying a user profile ID produce no Safety Cases for the platform. The team therefore confirms that its bucket can take both before connecting it. Only a platform whose customers all hold their own key and bucket skips this step.